A developer runs a travel-itinerary app that shows a ten-day plan as Claude writes it. Users on hotel Wi-Fi often lose the connection around day seven, and the app currently throws everything away and starts over.

For Claude 4.6 and later models on the Messages API, an interrupted stream can be recovered with a capture-and-resume strategy in three steps:

1. **Capture the partial response.** Save all content that arrived successfully before the error.
2. **Construct a continuation request.** Send a new API request with a user message that contains the partial response and an instruction to continue.
3. **Resume streaming.** Receive the rest of the response from the point of interruption.

The itinerary text resumes from the most recent text block. One exception applies: a stream that uses structured outputs or strict tools should be discarded and requested again.